**Looked up `user_id` from a Safety Case Transcript in our users table and found nothing. The value starts with `sesn_`. What am I looking at?**

That message came from a Claude Managed Agents session. In Enterprise Frontier Safeguards (beta), a Transcript is the JSON copy of a message in a Safety Case, and Transcripts from Managed Agents sessions follow their own pattern. The `request.metadata.user_id` field holds the session's ID (`sesn_...`) instead of your own user ID, which is why the lookup failed.

You can recognize these Transcripts by `request.model`, which is set to `claude-managed-agents`. Their `response` is `null`. Avoid parsing `request.messages` in them: it contains placeholder text, and the wording of that text can change.